A purchasing officer at a design agency must budget an AI subscription for 25 staff. She needs the seat price, the minimum size and whatever costs sit outside the seat fee.

Anthropic's Claude Enterprise plan, as listed on the Mercado Libre case study page, offers security, compliance and admin controls for the whole team. The listed price is US$20 plus tax per seat per month, billed annually. An annual commitment is required, and the minimum is 20 seats, so her 25 qualify. At that price, 25 seats come to US$6,000 a year before tax. Usage is extra: it is billed as you go at API rates, based on what the team uses. Usage limits apply, and price and plans are subject to change at Anthropic's discretion.